Reviewing process activity on a Linux host, an administrator notices that a Claude Code engine started at 02:00, when its owner was asleep. The owner's Claude Desktop had stayed connected to the host through an SSH remote session.

While Claude Desktop is connected, it can start new work on the host with no one at the device. Messages are one source of such work:

* **Automatic messages**: a message that no person sent, such as one from another session, can start an engine again.
* **Waiting messages**: a message that was still waiting to be sent goes out at the next launch or reconnection.

The host's unattended time limit (`unattendedLimitMinutes` in `/etc/claude-desktop-ssh/settings.json`, Linux hosts, Claude Desktop 6.6395.0 or later) doesn't count while the app is connected. It ends this work too, once no one has been connected for that long again.